A newsroom runs a research agent and a drafting agent in separate self-hosted sandboxes, both attached to one memory store. The developer inserts a 15-second pause after the researcher saves a finding, expecting the drafter to have it by then. Sometimes it doesn't.

The pause assumes a clock that Claude Managed Agents (beta) workers do not have. Memory is never synced on a timer. The worker checks the sync interval, 15 seconds by default, after each call to a tool running in the sandbox, such as `bash`, `read` or a custom tool. That call need not involve memory. If the interval has passed since the last sync, the worker syncs.

A finding therefore travels in two steps: the researcher's session must sync, and the drafter's session must sync too. Only after both does the change arrive, so the delay has no fixed length and no pause guarantees it.